**`Anthropic::Client.new(max_retries: 10)` in a Ruby async tools loop**

`Anthropic::Client.new(max_retries: 10)` creates a Claude Ruby SDK client with 10 retries, so that a short API overload doesn't end the loop while a tool call is running. Async tools on the Messages API need two more things in Ruby: a hash in `tools` that declares the wait tool, and `status: "running"` on the first `tool_result` of a slow call. The final result for that call is sent when the work is done.

```ruby
client = Anthropic::Client.new(max_retries: 10)
wait_tool = {type: "wait_20261101", name: "wait", max_wait_seconds: 600}
```